# Pre-launch checklist: a tool-using assistant on Claude Sonnet 5.5 with `between_tools`

Use this list before shipping a Claude API assistant that calls tools and should skip up-front thinking on Claude Sonnet 5.5.

**1. The request carries the right thinking setting.** The lowest thinking setting on Claude Sonnet 5.5, and the one an integration running with thinking off today should switch to, is:

```json
"thinking": {"type": "between_tools"}
```

**2. Effort is `high` or below.** Effort controls how much the model thinks. A request that combines `between_tools` with `xhigh` or `max` gets a 400 error, so check every configuration path that can set the level.

**3. No prompt tells the model not to think.** Search the prompts for such wording and delete it. Under `between_tools`, these instructions make Claude Sonnet 5.5 more likely to write internal XML tags in the output that users see.

**4. The client branches on each content block's type.** A response is a list of content blocks, and the first one may not be `text`. Under `between_tools`, a progress-update `thinking` block can come first. If the product also sends requests with adaptive thinking, those responses can open with a `thinking` block whose `thinking` field is empty, which is what the default `display: "omitted"` produces.

**5. Assistant turns go back whole.** Claude Sonnet 5.5 still writes notes between tool calls under `between_tools`. A note longer than a sentence or two arrives as a `thinking` block that carries a summary of it. When the conversation continues, return each such block unchanged with the rest of the assistant turn. The model then receives the full note it wrote, although your client only saw the summary. Confirm that no history-building step filters or edits these blocks.